# How to Prompt Claude for an Interactive Visual Explanation

Claude can draw a diagram, chart or interactive visual directly inside its chat answer. It does this unprompted when it would help, but you can also request one outright. These steps shape what you get.

**1. Skip the uploads.** No files are required. Your prompt carries all the context.

**2. State what you already understand.** One line is enough. It tells Claude where not to start, so it skips the familiar part and spends more of the visual on what is unclear.

**3. Name what isn't clicking.** This is what Claude builds the visual around.

**4. Ask for controls if you want them.** Words such as "interactive," "let me adjust," or "something I can play with" steer Claude toward sliders and controls. A plainer description tends to produce a static image.

Here is a prompt that does all four:

> I'm learning orbital mechanics and I understand that the planet speeds up when it's close to the sun and slows down when it's far. But I don't understand why that trade-off exists. Why can't it just go fast the whole time? Help me understand with a well crafted, interactive, dynamic visualization.

The first sentence marks the known ground, so Claude does not spend the visual showing that the planet speeds up. The next two sentences point at the missing "why," which is the part that gets animated. The closing phrase "interactive, dynamic visualization" asks for a visual directly and is what gets a mechanism the student can run.